Inference hooks carry two access conditions. The feature, which lets an organization's AI security server (an HTTPS service) allow or deny governed Claude requests before inference, is offered only to Claude Enterprise organizations. Configuring it also takes the `organization:manage` permission in claude.ai. That permission belongs to exactly two roles, Owner and Primary owner, so a member with any other role cannot set the hooks up.